After a teammate changed the agent's configuration, Aisha's approval prompts stopped appearing. Her prompt function is still registered and its code is untouched. Comparing settings, she finds that the permission mode is now `dontAsk`.

That setting explains the silence. In the Claude Agent SDK, the `canUseTool` callback (`can_use_tool` in Python) fires when Claude wants to use a tool that nothing earlier in the permission flow has approved. The permission flow is the series of checks a call passes through, and deny rules, the permission mode and allow rules all come before the callback. In some configurations Claude Code doesn't call the callback, and `dontAsk` mode is one of them.

An application that depends on asking users therefore needs a configuration in which the callback is called, which rules out `dontAsk`. To check calls that run without the callback, Aisha can use a `PreToolUse` hook.